**A staging environment or vault file that gets skipped**

Suppose a Managed Agents environment saved as `staging-environment.yaml` is missed during a directory walk, while the same content named `environment_staging.yaml` is found. The difference is word order: the kind of resource must come first, as it also does in `agent.md`. A `vault.yaml` kept outside `vaults/` gets no help from its name at all and needs this line:

```yaml
type: vault
```

Both behaviors come from the recognition rules of `ant apply` in the Anthropic CLI.